# Listing versus streaming session thread events in the Claude API (beta)

The beta sessions reference of the Claude API groups two endpoints under the heading Events for session threads. Both deal with the events of a single thread within a session, and both name that thread through two path parameters: `session_id`, the ID of the session, and `thread_id`, the ID of the thread.

| | List Session Thread Events | Stream Session Thread Events |
|---|---|---|
| HTTP method | `GET` | `GET` |
| Path | `/v1/sessions/{session_id}/threads/{thread_id}/events` | `/v1/sessions/{session_id}/threads/{thread_id}/stream` |
| Path parameters | `session_id`, `thread_id` | `session_id`, `thread_id` |
| Final path segment | `events` | `stream` |
| What it does | Lists the thread's events | Streams the thread's events |

The two paths match up to the thread ID. Each starts at `/v1/sessions/`, continues with the session ID, then `/threads/`, then the thread ID. Only the last segment separates them. A request ending in `/events` calls List Session Thread Events, and a request ending in `/stream` calls Stream Session Thread Events.

One detail is easy to get wrong. The streaming endpoint's name includes the word "Events", yet its path does not contain an `events` segment: `stream` comes directly after `{thread_id}`. The HTTP method gives no help in telling the pair apart either, since listing and streaming are both `GET` requests. Both endpoints are documented in the beta part of the Claude API reference.